**Four accepted credentials for calling a tunneled server**

Messages API authentication for MCP tunnels on Claude Platform (research preview) is tied to the workspace where the tunnel was created; make the request there. Any of these works:

- a CLI sign-in token for that workspace
- a Workload Identity Federation token for that workspace with the `workspace:inference` or `workspace:developer` scope
- a Developer API key scoped to that workspace
- a Developer API key scoped to the organization, with the `anthropic-workspace-id` header set to that workspace

The `workspace:manage_tunnels` scope doesn't grant access to the Messages API.